**Our coding agents keep shipping changes that nobody on the team really follows. Does CodeRabbit do anything to make those easier to understand?**

Yes, that is one of the uses CodeRabbit lists on its Claude Marketplace page, under the heading "Understand agent-generated changes." CodeRabbit, a code review platform powered by Claude, offers three aids for this: semantic diffs, logic diagrams and visual walkthroughs. Their stated purpose is to let a team comprehend what AI shipped. For a group whose agents produce changes faster than people can read them, those three outputs are what CodeRabbit provides to explain the work.